Hiroshi has to review 200 integration folders and would like one helper per folder. So far he has been asking Claude Code to delegate a few at a time, and the arithmetic says he will be at it for many rounds.

The options in Claude Code work at different scales. Subagents, the workers Claude spawns, cover a few delegated tasks per turn, and skills operate at the same scale. An agent team is a handful of long-running peer sessions under a lead agent. A dynamic workflow, a JavaScript script that Claude writes and a runtime executes in the background, runs dozens to hundreds of agents per run.

Only the workflow matches the size of Hiroshi's review. He describes the task and asks Claude to write one. His team runs Claude Code on Microsoft Foundry, one of the platforms where dynamic workflows are available.